Teams that reach Claude through Claude in Amazon Bedrock, Claude Platform on AWS, Claude Models on Google Cloud, or Claude in Microsoft Foundry can't rely on a Claude Platform organization's list of trusted IP ranges to limit that traffic. All four are named limitations of IP allowlisting, the beta feature that denies covered requests from unlisted addresses, and the feature has no effect on them.